A mobile app's CI assistant starts job 12 and tells Claude that it is underway. Claude returns an empty response, which the developer discards. The job then finishes. He appends the outcome to the "still running" text, and Claude waits instead of reporting.

That initial block is the async tool call's first running result. With the response left out of `messages`, the last `user` message still holds it, and one message allows one result per call. The Claude API accepts a block combining both texts, but wording about ongoing work can lead Claude to call `wait` and skip reporting the outcome.

Replace the block with the final result alone, keeping the job ID:

```json
{
  "role": "user",
  "content": [
    {
      "type": "tool_result",
      "tool_use_id": "toolu_01",
      "content": "Job 12: 227 passed, 1 failed: test_login"
    }
  ]
}
```